Priya builds a tool that turns customer emails into short summaries with Claude. She spent a week polishing the wording of her instructions, and the results look fine to her, yet she cannot tell her manager whether the tool is dependable.

She has covered only half of the job. Reliable AI applications built on Claude depend on two separate concepts. The first is prompt engineering, which supplies techniques for crafting better prompts. The second is prompt evaluation, which measures how well those prompts actually work. Priya's week of rewording was effort on the writing side, and her manager's question belongs to the measuring side. Her next step is to keep improving the prompt with engineering techniques and to add automated testing that produces objective metrics on the summaries. Those metrics give her an answer based on data instead of an impression.